Switching off customer-managed encryption keys on a user profile also removes the key from every region. That happens when a request to the Claude API's beta Update Google-Managed Data Controls endpoint, which covers Claude on Google Cloud's Agent Platform, sends `"cmek": {"type": "disabled"}`. The other value, `"cmek": {"type": "enabled"}`, serves two purposes: activating the control, and altering its keys when it is already active. The parameter carrying both values is `cmek`, the customer-managed encryption key control.